"Selection set != holdout" states that the data split whose score picks each round's winner cannot also give an unbiased final result. In a Claude cost-reduction search that split is a selection set, even where it is called "test". The headline figure comes from confirm runs that were registered in advance. Shrinkage from train to holdout is expected.